**Pretty sure all the Anthropic SDKs write failed tool calls to the log. So why is my C# log empty after a tool threw?**

Only one SDK does that. In the beta tool runner, logging of tool failures depends on the language. When a tool raises an unhandled exception, the Python SDK records the whole exception, stack trace included, through Python's standard `logging` module. No other SDK logs a failed tool, so C# stays silent, as do TypeScript, Go, Java, PHP, and Ruby.

The fix goes inside the tool function. Catch the exception there, write it to your logger, and then either return a result or rethrow. An exception that leaves the tool is caught by the runner and sent to Claude as a tool result with `is_error: true`.